After moving a batch script into an agent's sandbox, the maintainer of a product-review summarizer saw mixed results: some of the script's requests to Claude went through and others were refused. The network settings looked correct.

They may well be. In Claude Managed Agents (beta), code in a sandbox with `limited` networking can call the Claude API once `allowed_hosts`, the environment's list of reachable hosts, lets it reach `api.anthropic.com`:

```json
{
  "type": "limited",
  "allowed_hosts": ["api.anthropic.com"]
}
```

Reaching the host does not guarantee acceptance. The API turns away some of these calls, and the outcome depends on what the call does and on which organization owns the key. It rejects fewer of them before December 14, 2026, so tests run earlier do not show the full set. A separate rule applies in any environment: the agent should not be given a Claude API key or access token, even in a vault.